Direct API calls are one way to connect an AI agent to a service. The agent either writes code that issues HTTP requests inside a code-execution sandbox or uses a generic function-calling tool. In its April 22, 2026 article on MCP, Anthropic says most teams start here, and that it works fine for one agent talking to one service, or for a small number of integrations not reused across agent platforms. At scale, every agent–service pair becomes a bespoke integration with its own auth handling, tool descriptions and edge cases, which Anthropic calls the M×N integration problem.